The function that looks up order status already lives inside Kenji's web shop backend, and he has no wish to move it. He wants his support agent to request a lookup while his own code does the actual work.

A custom tool in Claude Managed Agents on Amazon Bedrock (beta) fits this arrangement. A custom tool is one that the API client runs, rather than the agent. Kenji adds it as an entry in the `tools` array when he creates the agent with `POST /anthropic/v1/agents`.

When the agent calls the tool, the call reaches Kenji's backend, which is the API client here, as an `agent.custom_tool_use` event. Each event says what the client does next, so his handler reads the event and follows it instead of assuming that every call should run immediately. The tool's `permission_policy` sets how the server decides each call.